# Worked Example: An IAM Identity Center User Moves Claude Code to Amazon Bedrock

Priya reaches her company's AWS account through IAM Identity Center and wants Claude Code to use Amazon Bedrock. The AWS-side prerequisites, which are completed once per account, are already done. The Claude Code side remains, and the login wizard handles that.

**Getting credentials.** For someone who accesses AWS through IAM Identity Center, the method to use is an SSO profile. It signs her in through the browser and provides temporary credentials. In Bash she runs the following, with her own profile name in place of `your-profile-name`:

```bash
aws sso login --profile=your-profile-name

export AWS_PROFILE=your-profile-name
```

**Opening the wizard.** A user who is not signed in runs `claude` and, at the login prompt, selects **3rd-party platform** followed by **Amazon Bedrock**. Priya is already signed in, so `claude` brings up the chat prompt. The route from there is the `/setup-bedrock` command.

She looks for it in the command menu and does not find it. Claude Code keeps the command out of the menu until `CLAUDE_CODE_USE_BEDROCK=1` is set, which has not happened on her machine. She types `/setup-bedrock` in full, and the wizard opens.

**Choosing how to authenticate.** The wizard presents four options: an AWS profile detected from `~/.aws`, an Amazon Bedrock API key, an access key and secret, or credentials already in the environment. Priya selects her AWS profile and continues through the remaining prompts.